**Nested server requests ruled out an MCP opt-in capability**

Server requests in the Model Context Protocol (MCP) are designed to be nested: a server asks for sampling or elicitation while handling an operation the client began, such as `tools/call`. A capability letting servers send those requests outside any client operation would run against that principle. It would further complicate the protocol for something nobody was known to need. Both objections led SEP-2260 (created 2026-02-16, now Final and not updated for later protocol changes) to reject the capability flag alternative, whose suggested name was `sampling.standalone`.